**Decision guide: attributing Claude Code usage on Google Cloud**

Which mechanism to use depends on the question being asked. The options below come from Anthropic's guidance for platform teams and rely on Claude Code's OpenTelemetry export.

**If the question is who used it,** rely on the Claude apps gateway, the self-hosted service that runs between Claude Code and Claude on Google Cloud. Every export it handles is tagged with the developer's verified email and identity provider (IdP) groups, taken from sign-in rather than from client-side settings. Setup is done in one place: once the gateway has a telemetry destination, signed-in developers have telemetry on, and no administrator has to configure each machine.

**If the question is which department or cost center the usage belongs to,** define custom tags with the `OTEL_RESOURCE_ATTRIBUTES` environment variable. Anthropic's example value is:

```
department=engineering,cost_center=eng-123
```

Claude Code adds these tags to all metrics and events. The metrics arrive with the attributes attached in Google Cloud Monitoring, or in another monitoring solution such as Grafana or Splunk, where they can be filtered and aggregated.

**If the question is how widely it is being adopted,** read the adoption view in Cloud Monitoring. A typical one lists active developers, sessions over the last 24 hours and total tokens consumed.

**If the question is whether spend caps are stopping people,** watch the blocked-requests figure on that dashboard. It rises when developers hit the caps that the gateway enforces. Anthropic's suggestion is to pair the metric with the ticketing system the organization already runs, as a workflow through which developers can ask for a higher cap.